**Q: I'm new to this. I've run all the setup cells in the Claude Cookbook "Tool evaluation" notebook. What actually starts the evaluation?**

Three lines of Python do it in that notebook (published September 10, 2025):

```python
tools = [calculator_tool]

report = run_evaluation(eval_path="evaluation.xml", tools=tools)

print(report)
```

The first line puts the notebook's example tool definition, `calculator_tool`, into a list, because `run_evaluation` expects a list of tool definitions even when there is only one. The second line points the function at `evaluation.xml`, the XML file of tasks and expected answers, and runs each task with that tool available to the agent. The call returns the report as a string, so the final `print(report)` is what displays the summary metrics and the per-task results.